**Matching a repository's commit style, then checking before a push**

Before anything is pushed, both the commit message and the changes should always be reviewed, even when the message was generated automatically. The case for automatic drafting is that the commit message analysis learns from the style of the repository it runs in, so the recommendation is to hand the drafting to Claude. Both pieces of advice appear among the tips in the README for Anthropic's Commit Commands Plugin, which provides the `/commit` and `/commit-push-pr` slash commands.